`items` is the read-only list returned by the `anthropic_organization_users` data source in the Anthropic Terraform provider, which is in public beta. Every entry describes one user with five read-only attributes, all of type String: `added_at`, `email`, `id`, `name` and `role`. The `added_at` value is an RFC 3339 datetime string that indicates when the user joined the organization.

```hcl
data "anthropic_organization_users" "all" {}

output "names" {
  value = data.anthropic_organization_users.all.items[*].name
}
```